**Self-test: match the Files API spelling to the Anthropic SDK**

Each Anthropic SDK has a stable namespace for the Claude Files API and a beta namespace, and at some release each beta namespace ceased to send the `files-api-2025-04-14` header. Answer each question before reading on.

**1. A snippet calls `client.beta().files()` and `.add_beta()`. Which language is it?**
Rust. Its stable counterpart is `client.files()`. The Rust beta namespace has never sent `files-api-2025-04-14`, because the change dates from 0.1.0, the first release.

**2. The same accessors appear, but with `.addBeta()`. What now?**
Java, which shares `client.files()` and `client.beta().files()` with Rust. Java's beta namespace dropped the header in 2.59.0.

**3. Which SDKs capitalize the names?**
C# and Go. Both use `client.Files` for stable calls and `client.Beta.Files` for beta ones, and both take betas in `Betas`. The header was removed in C# 12.44.0 and in Go 1.68.0.

**4. Where do classes in `Anthropic\Beta` come from?**
They belong to the PHP SDK's beta namespace, `$client->beta->files`. The stable one is `$client->files`, betas go in `betas`, and release 0.45.0 stopped sending the header.

**5. Can you name the language from `client.beta.files` alone?**
No. Python, TypeScript and Ruby all spell it that way, all use `client.files` as the stable namespace, and all pass betas in `betas`.

**6. A Ruby project is on 1.2.0 or a nearby release below 1.67.0. Does its beta namespace send the header?**
Yes. The 1.2.0 threshold belongs to Python. Ruby changed in 1.67.0 and TypeScript in 0.122.0, so version numbers can't be compared across languages.